**Making invalid thinking always raise an error**

A C# service calls both Claude Sonnet 5.6 and Claude Haiku 5.5. By default, when it resends thinking after changing earlier content, the first model returns a 400 error and the second might not. To have the Claude API reject every such prefix check failure with a catchable 400, the service sends the value `"error"` on all requests, along with the beta header `thinking-binding-controls-2026-08-01`. The field is `thinking.block_binding.prefix_mismatch_behavior`, written `PrefixMismatchBehavior` in the C# and Go SDKs and `prefixMismatchBehavior` in the Java and PHP SDKs.